**I'm creating the Azure federation rule through Anthropic's Admin API instead of the Console wizard. How should I pin the managed identity?**

Set `claims.oid` in the rule's `match` block to the managed identity's full object ID, as an exact value:

```json
"match": {
  "audience": "<APP_ID>",
  "claims": {
    "oid": "9f8e7d6c-1a2b-3c4d-5e6f-...",
    "tid": "<TENANT_ID>"
  }
}
```

The ID is abbreviated above, so enter the whole GUID. The `audience` shown is the v2.0 form, the audience app registration's client ID. A `subject_prefix`, which matches the token's `sub` claim, is equivalent when it holds that same full object ID, and the Claude Console wizard sets both fields. Never put a wildcard or a partial GUID in `subject_prefix`, because it then matches more Microsoft Entra identities than you intend.